**Auto-resume means one bill and a complete answer, right?**

*The Anthropic SDK gives me one response when it resumes automatically, so I'm assuming it counts as one request and is always finished.*

Both assumptions are wrong. With Resumable Messages (beta), an SDK helper such as Python's `BetaAutoResumeMiddleware` merges several requests into one response, but the API bills every one of those underlying requests.

Completion isn't guaranteed either. The combined response may be unfinished in two cases: the turn hits the limit you set on resuming requests (`max_resumes` in Python), or it gets no resumption token, the value needed to continue a paused turn. Check the last response before using it. A `stop_reason` of `end_turn` means that the turn is finished.